**I administer our school's Padlet library. Is the Claude connector only for teachers making boards, or does it handle admin work?**

It handles admin work too. For admins of school and team libraries, the Padlet connector for Claude manages membership and invitations, along with permissions set per role. It also covers single sign-on (SSO) configuration, both OAuth providers and SAML. Beyond that, library admins can use it to manage approved email domains, content safety, and which attachment types are allowed. These capabilities are described specifically for school and team library admins.